**Q: On Claude Platform on AWS I deny `Create*`, `Update*`, `Delete*` and `Archive*`. That blocks all writes to environments, right?**

One action slips through. `ProcessEnvironmentWork`, which self-hosted sandbox workers use to acknowledge, heartbeat, stop and post results on work items, matches none of those four wildcards. A principal that holds it can still write under `/v1/environments`.

A related gap affects narrower policies: denying only `aws-external-anthropic:Delete*` leaves `ArchiveEnvironment` unblocked, so environments can still be archived.

Closing every write route under `/v1/environments` takes a deny on these five IAM actions:

```text
aws-external-anthropic:CreateEnvironment
aws-external-anthropic:UpdateEnvironment
aws-external-anthropic:ArchiveEnvironment
aws-external-anthropic:DeleteEnvironment
aws-external-anthropic:ProcessEnvironmentWork
```

If you keep your wildcard approach, add `ProcessEnvironmentWork` to the deny by name.